# Worked example: one question from November 2025, five Claude models

A teacher wants to ask Claude about a news event from November 2025 and wonders which models could have encountered it in training. The method is to compare the event's date with each model's knowledge cutoff, the month through which the model's training data runs.

| Model | Trained on data up until | Position of November 2025 |
|---|---|---|
| Claude Opus 4.8 | January 2026 | Before the cutoff |
| Claude Opus 4.7 | January 2026 | Before the cutoff |
| Claude Opus 4.6 | August 2025 | After the cutoff |
| Claude Sonnet 4.6 | August 2025 | After the cutoff |
| Claude Haiku 4.5 | July 2025 | After the cutoff |

Take the rows in turn. Claude Opus 4.8 and Claude Opus 4.7 share a January 2026 cutoff, two months later than the event, so the event falls within their training period. Claude Opus 4.6 and Claude Sonnet 4.6 stop at August 2025, three months too early. Claude Haiku 4.5 ends one month sooner still, in July 2025, and misses the event by four months.

For the three models in the lower rows, the question concerns something more recent than their training data, and they may not have accurate information about it. The teacher should regard an answer on this event from Claude Opus 4.6, Claude Sonnet 4.6 or Claude Haiku 4.5 as possibly wrong.

Changing the date changes the outcome. An event from March 2025 precedes all five cutoffs, and an event from March 2026 follows all five.